An engineer at a logistics company wants an autonomous agent to reconcile shipping manifests. His integration tool sends raw HTTP requests, with no SDK involved, and he needs to know whether Anthropic's hosted agent service requires anything special in each call.

It does: Claude Managed Agents, the pre-built agent harness that runs in managed infrastructure, is in beta, and each request to a Managed Agents endpoint needs a beta header. The value is `managed-agents-2026-04-01`, sent in raw HTTP like this:

```http
anthropic-beta: managed-agents-2026-04-01
```

The SDK and the `ant` CLI set this header automatically, so only hand-built requests need it added. Where a specific Managed Agents feature comes with different header instructions of its own, those take precedence. Using cloud or self-hosted sandboxes doesn't require applying to join the beta.